**Q: I've searched our logs after an `injection failed` error from Claude Tag and there's no trace of any sign-in attempt. What now?**

First allow for log delivery delay. Then rule out two exceptions in Claude Tag's federated agent access. For an AWS role, unless the reason says the sign-in was refused, no new CloudTrail event can mean Claude reused credentials from an earlier sign-in. For a Google Cloud identity, no entry can mean Google refused the exchange without logging it. Otherwise, if your logs show no attempt at the time of the request and the reason doesn't say the sign-in was refused, Claude's identity token wasn't issued. Contact Anthropic in that case.